**Head-to-head test of two Claude models, no answer key yet. Model A's responses read well. Use them as the key?**

No. When the question is A versus B, model A's outputs should never be the gold answers (the references that the eval treats as correct). Reference-match scoring gives credit for resembling the reference, so if model A wrote the references, the score rewards imitating model A. Being right is a different property, and this setup doesn't measure it. Model B could give a correct answer in its own style and still lose points.

The same rule applies in reverse: model B's outputs can't be the key either, since that would tilt the comparison toward B. However good the responses look, a key written by one contestant can't decide between the two.